The agent identity token in self-hosted Claude Managed Agents is a short-lived signed JWT that tells an MCP gateway which agent is calling. It should stop at the gateway. After checking the token, the gateway calls each tool with the gateway's own credential and never passes the token on. Anyone who holds the token can act as the agent at the token's audience until it expires.